A project-management startup has a customer, a design agency, recorded twice in its database. An engineer creates a user profile for each record and plans to tie both to the agency's single Claude organization.

Claude Platform OAuth linked billing (in beta on the Claude API) doesn't allow that layout. It uses a record called a connection, which ties a customer's Claude organization to one of the app's user profiles. The limit runs in both directions: a customer's organization can have only one connection to the app at a time, and each of the app's profiles can also have only one connection at a time.

If the first profile is linked, trying to link the second to the same organization fails with `user_profile_already_linked`. The engineer should pick one profile for the agency and bill the agency through it.